**`id`, `created_at` and `updated_at` in Get RBAC Role**

The `id`, `created_at` and `updated_at` fields appear in the example response of Get RBAC Role, the beta Claude API endpoint that retrieves an RBAC (role-based access control) Role for Claude Enterprise organizations only. The example `id` begins with `rbac_role_`, and the other two fields hold timestamps:

```json
"id": "rbac_role_016J8xVtKpDq3Wy9ZmN2hR4s",
"created_at": "2024-10-30T23:58:27.427722Z",
"updated_at": "2024-10-30T23:58:27.427722Z"
```